The Klaviyo plugin in the Claude marketplace offers two tools each for flows, lists and segments:

```
get_flows
get_flow
get_lists
get_list
get_segments
get_segment
```

Every pair follows one naming pattern, with a plural form and a singular form. All six names begin with `get_`, and they account for six of the 24 tools in the plugin's listing.